Self-hosting under Legacy ZDR is the only case in which agents built on `/v1/agents`, `/v1/sessions` and `/v1/environments` are eligible for zero data retention (ZDR). Outside it, they are not eligible. For HIPAA the status is not eligible across every sub-feature, including the live text previews known as event deltas. These three endpoints, and the terms attached to them, belong to Claude Managed Agents, which is in beta.